**When to report where a browser download was saved (Claude Messages API)**

Whether a finished browser download's location is reported depends on who can open the file. If another tool in the same environment can read it, the location on the executor's filesystem goes in `path`. Otherwise `path` is left out. The file's size can be given in the optional `size_bytes`. Both fields sit beside `download_id` and `url` on the `download_completed` state change, which a caller sends to the Claude Messages API in the `state_changes` array of a `browser_state` block. This entry omits the location:

```json
{"type": "download_completed", "download_id": "d8", "url": "https://example.com/a.zip", "size_bytes": 512}
```